**Questions and answers: record-keeping in the state Medicaid policy crawl**

*What is being recorded?*
The fraud-detection skill in Anthropic's healthcare plugin, published in the GitHub repository anthropics/healthcare, includes loop instructions at `state-policy/CRAWL.md`. The crawl they describe is self-paced and called from `/loop`. On every tick, meaning one pass of the loop, Claude finds a single state's Medicaid provider-policy index, uses Chrome to scrape the links to its policy PDFs, saves them in `<state>.json`, and marks the state off on a checklist.

*Which file is the checklist, and when is it changed?*
It is `STATES.md`. Claude updates it after the state's config has been written.

*What exactly changes in the row?*
The marker flips from `[ ]` to `[x]`. Three details are filled in as well: the index URL, the count of PDFs, and a note limited to one line.

*Which files go into the commit?*
Two files are committed together, the new `<state>.json` and the edited `STATES.md`.

*Is there a required commit message?*
Yes. It follows this template, with the state in place of `<ST>`:

```
state-policy: add <ST> scraper config
```

*Is every commit pushed?*
No. Committing is a step of each tick, but pushing is not. The instructions call for a push every ~5 states or when stopping.

*Do downloaded PDFs come out of a tick?*
They do not. The loop is told not to download them, and the script `fetch-reference.js` handles that once the configs exist.